A procurement lead hears that a company automated a complicated process in under an hour, and she wonders whether her brand-new vendor approval routine could be packaged just as quickly.

The story is Jamf's performance review skill for Claude Cowork, and Anthropic's deployment guide explains why it was fast. The guide presents it as an illustration of the jump from Level 1, where Claude is handed real work and returns a finished deliverable, to Level 2, where a workflow is encoded as a skill. Jamf's HR team had run the review process by hand against its spreadsheet enough times to know exactly what "good" looked like. Encoding it took 45 minutes because the workflow was already proven, and the skill just made it repeatable.

Her routine lacks that history, so the condition behind Jamf's 45 minutes is not yet met: the runs by hand came first.